The `/explore-data` skill, in the data analyst plugin of Anthropic's knowledge-work-plugins repository, includes a Markdown schema documentation template for documenting a dataset for team use. The template opens with the table name and six header fields:

```markdown
## Table: [schema.table_name]

**Description**: [What this table represents]
**Grain**: [One row per...]
**Primary Key**: [column(s)]
**Row Count**: [approximate, with date]
**Update Frequency**: [real-time / hourly / daily / weekly]
**Owner**: [team or person responsible]
```

Grain states what a single row stands for, and the row count is approximate and dated.